Keeping software inside the company avoids most copyleft obligations, since nothing is distributed, but it does not remove every concern. If people outside the company interact with the software over the network, AGPL still triggers. Giving attribution for permissively licensed packages also remains good hygiene. That is the position on internal-only deployments taken by the `oss-review` open source license compliance skill, found in the ip-legal plugin of Anthropic's claude-for-legal repository.